**Worked Example: From 3 Parts Found to 480 Parts Suspect**

The `ncr-writeup` skill in Anthropic's Claude for Manufacturing plugin writes nonconformance reports, and its reference illustrates scoping with work order WO-88201.

**The facts.** Three defective parts were found. The work order covered 480 parts, all machined from material lot LOT-77219 on one setup with no intervening tool change.

**Step 1: Set aside the found count.** The reference holds that the quantity found is almost never the quantity suspect. When a cause could have affected the whole run, the whole run stays suspect until proven otherwise. These three parts came from a first-article recheck, not a full inspection.

**Step 2: Reason outward from the cause.** One setup with no intervening tool change puts the whole run on that setup in scope. One material lot puts every part from that lot in scope, even across several work orders and several weeks. Only a genuinely one-off event, such as a dropped part or a single mis-load, is confined to that part.

**Step 3: Write the reasoning down.** `scope_reasoning` is a required field. The reference's sample reads:

> "All 480 parts on WO-88201 were machined from LOT-77219 on one setup with no intervening tool change, so the whole lot is suspect until sampled. The 3 found were a first-article recheck, not a full inspection."

The field is required because a run-wide cause and a single-part cause point at completely different root causes, and the number alone does not reveal which was assumed.

**Step 4: Leave the number as it stands.** The skill instructs Claude never to narrow the scope to make the number look better, calling that the failure that turns a contained problem into a recall. It regards a widened scope with an honest explanation as defensible and a narrow one built on traceability nobody has as indefensible.